How can an application learn that Claude's JSON did not follow the schema sent with the request? For models later than Claude 5.5, a stop reason in the response can signal it. Such a mismatch is rare but possible, so parsing code should allow for it. This exception applies to structured outputs on Claude Platform, where the schema goes in `output_config.format`.